JSON outputs and strict tool use solve different breakages, although both belong to structured outputs on Claude Platform. The first, configured with `output_config.format`, sets the format of the response that Claude gives. The second, switched on with `strict: true` on a tool, guarantees schema validation on tool names and inputs and is intended for applications that invalid tool inputs break.